A progress update in async tools on the Claude Messages API is a late result that is itself still running. Async tools let an application answer a slow tool call at once and deliver the outcome later; a late result is any further `tool_result` block for that earlier call. A progress update reuses the original call's `tool_use_id` and sets `status` to `"running"`, so Claude receives partial output while the work goes on:

```json
{
  "type": "tool_result",
  "tool_use_id": "toolu_01",
  "content": "Job 12: 120 of 228 tests done so far. FAILED test_login",
  "status": "running"
}
```